Claude Code can refuse a request and withhold the user's claude.ai login, and the right response depends on which message appears. A restart of Claude Code is all that `Restart Claude Code to finish signing in` requires. A connection check followed by a restart addresses `Couldn't load your organization's settings`, and the administrator should hear about it if it comes back afterward. An administrator has to fix the API key helper configuration when the message is `Your organization's settings need an update`.